Reading a field shared by several variants takes no conversion step in the Anthropic Go SDK. If a response value could be a `Dog` or a `Cat` (illustrative types) and both have an `Owner`, code reaches the owner straight from the value, since the fields of all object variants are merged into one struct. Primitive alternatives appear in that struct too, as `Of`-prefixed fields with the tag `json:"...,inline"`. This flattened struct is the SDK's response union.

```go
if animal.Owner.Address.ZipCode == "" {
	panic("missing zip code")
}
```